Fatima inherited laptops on which a previous administrator pre-approved a deployment command in Claude Code. She wants developers to be asked before it runs, and she searches the admin console for a way to delete that approval.

There is none: the Enterprise Admin Console can't remove allow rules that live in a computer's managed settings. What Fatima can use is the order in which Claude Code evaluates rules. While a developer is signed in, it applies a `permissions.deny` or `permissions.ask` rule before an allow rule, whichever of the two sets of settings each rule comes from.

So she adds a rule for that command to the console's JSON: an ask rule to get a prompt, or a deny rule to block it. Before Claude Code 2.1.337, the computer's `permissions.allow` stops applying at sign-in anyway.